**Our pipeline uploads the saved Terraform plan as a build artifact so that reviewers can look at it. We use the Anthropic provider. Anything to worry about?**

Yes: handle that artifact as a secret. With the Anthropic Terraform provider (`anthropics/anthropic`), saved plans count as secrets, and so does any state or plan artifact that CI produces. One reason is that a saved plan records the value of every variable that isn't declared with `ephemeral = true`. Give the uploaded file the protection that you give your other secrets.

State files have a firm rule as well: never commit `.tfstate` files. The lock file, `.terraform.lock.hcl`, is different and should be committed.